**Undoing the quick entry shortcut**

*Checked "Turn on shortcut" during setup on my Mac. Changed my mind. Am I stuck with it?*

No, you can reverse that choice at any time. The checkbox enabled a shortcut for quick entry, the Claude Desktop feature on macOS that lets you reach Claude from whatever app you're in. To disable quick entry shortcuts, open Claude Desktop and go to **Settings > Desktop app**. If your copy shows the older Settings layout, look for **Settings > System**, under **This computer**. The two items to find there are **Quick access shortcut**, which opens the quick entry text box (double-tap Option by default), and **Voice shortcut**, which starts dictation.